# Questions about certificate files in a Docker Compose MCP tunnel

These answers apply to Claude Enterprise MCP tunnels deployed with Docker Compose, using either "your own CA" or "your own server certificate". A CA is the certificate authority that the tunnel trusts for the proxy's certificate.

**Does every install need a new CA?**
No. With your own CA, reuse its `ca.crt` and `ca.key` provided it was created for that option, is active on the tunnel, and hasn't been refused by setup. Delete your working copy of `ca.key` when you finish. With your own server certificate, reuse the `ca.crt` of the active CA you created for that option. The tunnel has two places for CAs, and a new CA takes one.

**Where do the files go with my own CA?**
After an Owner helps add the CA, put both files in `data/own-ca`. The directory has mode 0700, the files have mode 0400, and the owner and group are 65532. Change `--register-ca` to `--ca-dir=/data/own-ca` in `docker-compose.yaml`, then run:

```bash
docker compose run --rm -T setup
```

The original key of a newly created CA moves to your secrets manager. Setup reads the copy in `data/own-ca`, so leave it there.

**Where do they go with my own server certificate?**
Issue `tls.crt` and `tls.key` directly from a self-signed root CA, naming `*.<your-tunnel-domain>` or each route's hostname. Add the CA with an Owner, check the certificate, remove the `setup` service from the Compose file, and install the pair:

```bash
sudo install -m 0600 -o 65532 -g 65532 /path/to/tls.crt /path/to/tls.key data/
```